# Troubleshooting built-in tools in the TypeScript Agent SDK

**None of the task-tracking tools appear.**
Check the model first. From Claude Code v2.1.268, which the TypeScript Agent SDK bundles from v0.3.268, the default availability of `TodoWrite`, `TaskCreate`, `TaskGet`, `TaskUpdate` and `TaskList` is limited to Claude Opus 4.7, Claude Sonnet 4.6, Claude Haiku 4.5 and earlier models. On every other model you have to opt in. A model ID that Claude Code doesn't recognize counts as one of those other models.

**The Task tools appear, but `TodoWrite` doesn't (or the reverse).**
Claude Code provides one or the other. `TaskCreate`, `TaskGet`, `TaskUpdate` and `TaskList` are what an eligible session normally gets, and `CLAUDE_CODE_ENABLE_TASKS=0` swaps them for `TodoWrite`.

**A cron job created with `durable: true` didn't survive a restart.**
On `CronCreate`, that flag only requests persistence to `.claude/scheduled_tasks.json`. Some sessions don't offer durable scheduling, and there Claude Code accepts the flag but creates a session-only job. The `durable` field of the tool's output tells you whether the job persisted.

**`EnterWorktree` won't switch to the `path` you expected.**
Compare the target with the rule for the session's position. The first entry needs a registered worktree of the current repository, or of a repository nested inside it in a multi-repo workspace. Once inside a worktree session, only targets under the session repository's `.claude/worktrees/` are allowed.

**`allowedPrompts` on `ExitPlanMode` grants no Bash permissions.**
The field, an array of `{ tool: "Bash", prompt: string }`, is deprecated and ignored. It requested prompt-based Bash permissions for implementing the plan before Claude Code v2.1.205. Claude Code still accepts it so that existing callers and transcripts validate.